**The 10-minute limit on a held shell command**

Ten minutes is how long a paused command waits for a human decision before it is turned down. The limit belongs to Blast Radius, the Claude Code mod in claude-code-playground that pauses risky Bash calls and shows what they would change. An unanswered pane therefore leads to refusal, not execution. Pressing Esc to interrupt the turn also makes Blast Radius refuse the command it was holding.